Claude Models on Google Cloud (Anthropic managed) can be recognized in code by two signs. Its SDK client names contain `GoogleCloud` (`googlecloud` in Go), and its request URLs use the host `claude.googleapis.com`. Claude on Vertex AI, the Google-operated offering, shows different signs: client names containing `Vertex` (`vertex` in Go) and a host containing `aiplatform`, for example `aiplatform.googleapis.com`.